# How to prepare for and complete AI Fluency for students

These steps take a learner through the Claude Academy course AI Fluency for students, from preparation to the badge.

**Step 1: Take the foundations course first.** AI Fluency for students touches only lightly on the foundational AI Fluency concepts. For a deeper understanding, complete AI Fluency: Framework & Foundations before you begin the student-focused curriculum.

**Step 2: Have an AI chat tool available.** Access to one is recommended so that you can practice hands-on. The examples use Claude.ai, but any chatbot will work.

**Step 3: Work through the three sections.** Each section holds 2 lessons.

| Section | Lessons | Subject |
|---|---|---|
| Introduction and AI Fluency Framework | 2 | A summary of Delegation, Description, Discernment and Diligence in student contexts |
| AI Fluency Framework applications for students | 2 | Using those four Ds, the 4D framework, for learning and career planning |
| Conclusion & badge | 2 | Personal commitments for responsible AI collaboration and for maintaining agency |

The opening section is a summary of the four Ds, so it does not replace the deeper grounding that Step 1 provides.

**Step 4: Take the final assessment.** Once you have finished the course, you have the opportunity to take a final assessment and earn a completion badge.